`Connection`, `Content-Length`, `Host`, `Keep-Alive`, `TE`, `Trailer`, `Transfer-Encoding` and `Upgrade` are header names that a `bearer` credential in a Claude Tag Bundle can't set. Any name that starts with `Proxy-` is off limits too. A `bearer` credential adds HTTP headers to Claude's request, and it can't list the same name twice. The Claude Tag API (beta, Claude Enterprise organizations only) ignores case in these names.